A developer building an MCP tool with `region` and `api_key` parameters thinks about copying both into HTTP headers so that requests are easier to trace.

Under SEP-2243 (an MCP proposal for the Streamable HTTP transport, created 2026-02-04, now Final), only the region is a suitable candidate. The `x-mcp-header` extension, placed in a property's JSON Schema, marks a tool parameter to be mirrored into a header. Such values are visible to network intermediaries, including load balancers, proxies and logging systems.

Server developers therefore SHOULD NOT mark sensitive parameters, such as passwords, API keys, tokens and PII, with `x-mcp-header`. They SHOULD also document which parameters are exposed as headers. The developer annotates `region`, leaves `api_key` unannotated, and lists the exposed parameter in the server's documentation. The SEP is a historical record, so the current MCP specification has the final word on requirements.